# Which delete request fits your platform? Message Batches on the Claude API, AWS and Google Cloud

Removing a Message Batch is a `DELETE` request whose URL ends in `/v1/messages/batches/{message_batch_id}`, and the batch must have finished processing. The host, the credentials and the place where a workspace is named depend on where you call the Message Batches API.

## You call the Claude API directly

Send the request to `api.anthropic.com` with your API key as the bearer token.

```bash
curl https://api.anthropic.com/v1/messages/batches/$MESSAGE_BATCH_ID \
    -X DELETE \
    -H 'anthropic-version: 2026-10-21' \
    -H "Authorization: Bearer $ANTHROPIC_API_KEY"
```

## You use Claude Platform on AWS

Sign the request with AWS SigV4 through curl's `--aws-sigv4` option, and pass the workspace in the `anthropic-workspace-id` header. The region appears in both the host name and the signing string.

```bash
curl https://aws-external-anthropic.$AWS_REGION.api.aws/v1/messages/batches/$MESSAGE_BATCH_ID \
    -X DELETE \
    -H 'anthropic-version: 2026-10-21' \
    --aws-sigv4 "aws:amz:$AWS_REGION:aws-external-anthropic" \
    --user "$AWS_ACCESS_KEY_ID:$AWS_SECRET_ACCESS_KEY" \
    -H "x-amz-security-token: $AWS_SESSION_TOKEN" \
    -H "anthropic-workspace-id: $ANTHROPIC_AWS_WORKSPACE_ID"
```

## You use Google Cloud (Anthropic managed)

Here the project and the workspace are segments of the URL, and the bearer token is an access token printed by gcloud.

```bash
curl https://claude.googleapis.com/v1/projects/$ANTHROPIC_GOOGLE_CLOUD_PROJECT/locations/global/workspaces/$ANTHROPIC_GOOGLE_CLOUD_WORKSPACE_ID/invoke/v1/messages/batches/$MESSAGE_BATCH_ID \
    -X DELETE \
    -H 'anthropic-version: 2026-10-21' \
    -H "Authorization: Bearer $(gcloud auth application-default print-access-token)"
```

## Summary of the three commands

| Platform | Credentials | Workspace |
|---|---|---|
| Claude API | API key as bearer token | not named in the command |
| Claude Platform on AWS | SigV4 signature plus session token | header |
| Google Cloud (Anthropic managed) | gcloud access token as bearer token | URL |

All three commands send `anthropic-version: 2026-10-21`.